After a previous batch of proteins clumped in the tube, a process engineer wants the surfaces of the new binder designs examined early. Items B2 to B4 of the developability profile in Anthropic's binder-gauntlet skill describe them.

B2 covers charge: pI (isoelectric point), net charge at pH 7.4, the largest positive and negative surface patches, and the interface His count, which indicates pH sensitivity.

B3 covers hydrophobic surface: the largest hydrophobic patch and a SAP-like score. These are reported separately for the binding face and the rest of the surface, because the interface may be hydrophobic while the free surface should not be.

B4 finds aggregation-prone stretches and low-complexity or poly-ion runs. It uses a sliding-window hydrophobicity/β-propensity heuristic, or a dedicated predictor such as Aggrescan3D, CamSol or TANGO if installed and licensed where required. The skill shows developability descriptors against references, not as pass/fail.